**Which HTTP requests a Claude connector's file storage must answer**

A single `PUT` or `POST` carrying an entire file is what a connector's storage has to take when Claude sends it a user's file. A `GET` is what the storage has to answer when Claude fetches a file that a tool returns, and byte-range responses should be offered where the storage is capable of them. The first case is an upload and the second a download, the two halves of file transfers for Claude connectors, a feature built on an experimental MCP extension.